Calling `/usr/local/bin/docker ps` by its full path, or running the `make` target `make up`, can leave a Bash call in Claude Code's sandbox even though `docker *` is excluded. The same can happen to a command beginning with `sudo`, `eval`, `xargs`, or `unshare`, and to one whose name is taken from a variable. Other shapes exist too. All of them limit the reach of `sandbox.excludedCommands`, the setting that holds the exclusion:

```json
{ "sandbox": { "excludedCommands": ["docker *"] } }
```